**I want Claude to pull tables out of a PDF and build a slide deck and a workbook from them. I thought the code execution tool only had number-crunching libraries. Am I stuck?**

Not at all. The container for the Claude API's code execution tool has seven Python libraries pre-installed for file processing: openpyxl, xlsxwriter, pillow, pypdf, pdfplumber, python-docx and python-pptx. For your job, pypdf and pdfplumber work with PDFs, python-pptx with slide decks, and openpyxl and xlsxwriter with Excel workbooks. Pillow handles images, and python-docx handles Word documents. These sit alongside data science libraries such as pandas and numpy. Additional packages can't be installed at runtime, because the container has no internet access.